**Q: I keep seeing "programmatic tool calling" mentioned for Claude. Who writes the program, and where does it run?**

Claude writes it, and Anthropic's code execution sandbox runs it. In ordinary tool use on the Claude API, a sequence of calls means a series of roundtrips: a `tool_use` block requesting a call, a `tool_result` block returning the output, then the same again for the next call.

Programmatic tool calling collapses that sequence into a single code block. Where five calls would take five roundtrips, Claude emits one script that calls all five functions from within the sandbox. It suits chains of tool calls that can run as a single script, and the intermediate results never enter the conversation history.